Chidi's sales-coaching app has just received a short code from Zoom after a customer approved access. A code alone does not let him call the API, and he needs to know what his server does next.

In Zoom User Authorization OAuth, the app server exchanges that authorization code for tokens. The OAuth flows guide in the Zoom plugin for Claude, in anthropics/knowledge-work-plugins, shows the request:

```
POST /oauth/token
grant_type=authorization_code
code={CODE}
redirect_uri={URI}
Authorization: Basic {CLIENT_ID:CLIENT_SECRET}
```

Zoom returns `access_token`, `refresh_token` and `expires_in`. The app stores these tokens encrypted and per user, since each customer authorizes the app separately. With the tokens saved, Chidi's server calls the Zoom API on that customer's behalf using this header:

```
Authorization: Bearer {ACCESS_TOKEN}
```